**Q: Who owns a scheduled task I set up in my one-to-one DM with Claude in Slack, and what makes it go away?**

Claude Tag calls scheduled and run-once tasks routines. A routine you set up in a one-to-one direct message belongs to your own Claude account. To delete it, ask Claude in the same direct message where you set it up.

Two organization-level events treat it differently than you might expect. If you are removed from the Claude organization, the routine is turned off rather than deleted. If an Owner disconnects the Slack workspace, routines set up in its channels are deleted, but routines that members created in one-to-one direct messages are not.